"Required Standard of Care" is one part of protocol Section 6.6, Concomitant Therapy, in the clinical-trial-protocol skill from Anthropic's anthropics/healthcare repository. Under it, Claude specifies the medications that participants must continue because that standard of care cannot be withheld for ethical reasons. It also covers background therapy, which applies when the study intervention is added to standard of care.